**`@anthropic-ai/claude-agent-sdk`: a minimal TypeScript agent**

`@anthropic-ai/claude-agent-sdk` is the TypeScript package of the Claude Agent SDK, and a minimal agent imports only `query` from it. The script passes `query` one object with `prompt` and `options`, then reads the resulting messages in a `for await` loop. Because that loop sits at the top level, the file must be treated as an ES module.

```typescript
import { query } from "@anthropic-ai/claude-agent-sdk";

for await (const message of query({
  prompt: "Review utils.py for bugs that would cause crashes. Fix any issues you find.",
  options: {
    allowedTools: ["Read", "Glob"],
    permissionMode: "acceptEdits"
  }
})) {
  if (message.type === "result") {
    console.log(`Done: ${message.subtype}`);
  }
}
```